**`disableBrowserExternalNavigation`, `browserExternalPageTools` and `remoteControlAtStartup: false`**

These three entries in a device's Claude Code managed settings changed precedence in Claude Desktop v4.4212.0 (2026-10-29). Whether they are set in `managed-settings.json` or through its MDM or HKLM policy, the release made them apply even when the claude.ai admin console also has managed settings. For `remoteControlAtStartup`, the change was stated for the value `false`.